A freight-routing startup has one Claude model plan shipments while a second model gives it guidance. The developer upgraded the planning model to Claude Fable 5.2, left the guiding model on Claude Fable 5.1, and now gets a 400 `invalid_request_error`.

This setup uses the advisor tool, which is in beta. The model doing the work is the executor, and the model giving advice is the advisor. The advisor must be at least as capable as the executor. A Claude Fable 5.2 or Claude Mythos 5.2 executor therefore accepts just two advisors: Claude Fable 5.2 and Claude Mythos 5.2. Any other choice is rejected with that error, Claude Fable 5.1 and Claude Mythos 5.1 included.

In the same change that moves the executor, set the `model` in the advisor tool definition to `claude-fable-5-2` or `claude-mythos-5-2`:

```json
"model": "claude-fable-5-2"
```